**We run Claude Sonnet 5 with thinking disabled. What's the migration recipe for Claude Sonnet 5.6?**

Messages API code that ran without thinking moves over in four steps. First, send `thinking: {"type": "adaptive"}` or drop the field. Second, begin at `low` effort, the parameter that controls how much Claude Sonnet 5.6 thinks. Third, increase `max_tokens` (`maxTokens` in Java and PHP, `MaxTokens` in C# and Go). Fourth, make your response code handle thinking blocks. In Python:

```python
client = anthropic.Anthropic()

# Before
client.messages.create(
    model="claude-sonnet-5",
    max_tokens=4096,
    thinking={"type": "disabled"},
    output_config={"effort": "high"},
    messages=[{"role": "user", "content": "..."}],
)

# After
client.messages.create(
    model="claude-sonnet-5-6",
    max_tokens=20000,
    thinking={"type": "adaptive"},
    output_config={"effort": "low"},
    messages=[{"role": "user", "content": "..."}],
)
```